Whenever a scan flags a problem in her inventory app, Adaeze copies the finding into a to-do list and promises herself to fix it later. Weeks pass, she forgets how that part of the code works, and the repair takes twice as long.

Claude Code lets her skip the list. The `/security-review` command analyzes a codebase for vulnerabilities, and once Claude has identified them, she can ask it to implement the fixes directly. After reading the explanation of a flagged database query, for example, she might type:

```
Fix the SQL injection risk you found.
```

Finding and repairing both happen within her normal development workflow, so issues get addressed when they are easiest to resolve. Her usual manual code review still applies, since automated security reviews complement it and do not replace it.